# How to Write a Lint Command Like the One in `code-quality`

The `code-quality` sample plugin, part of the plugin-structure skill in Anthropic's plugin-dev plugin for Claude Code, includes a command file at `commands/lint.md`. These steps follow its pattern.

**1. Open with frontmatter.** Frontmatter is a YAML block between `---` lines at the top of a Markdown file. The sample gives two keys, `name` and `description`, and the Markdown instructions follow:

```markdown
---
name: lint
description: Run linting checks on the codebase
---
```

**2. Put the script in the plugin's top-level `scripts/` directory.** In `code-quality`, `run-linter.sh` sits there alongside `generate-report.py`. This folder is distinct from `hooks/scripts/`, which holds `validate-commit.sh` next to the hook configuration in `hooks/hooks.json`.

**3. Call the script through `${CLAUDE_PLUGIN_ROOT}`.** This variable is the portable way to refer to paths inside the plugin. The lint command runs:

```bash
bash ${CLAUDE_PLUGIN_ROOT}/scripts/run-linter.sh
```

**4. Spell out the process.** The sample instructs Claude to work out the project type and which linters are installed, run the fitting ones (ESLint, Pylint, RuboCop and so on), collect and format the results, and report issues with their location and severity.

**5. Define the report.** Findings are sorted into three groups:

- Critical issues (must fix)
- Warnings (should fix)
- Style suggestions (optional)

Each entry shows the file path and line number, a description of the issue, and a suggested fix when one is available.